Finance wants a yearly estimate for a warehouse tool that tags photos of damaged pallets overnight, and Ibrahim has been multiplying token counts by the base rates of Claude Sonnet 5.5, $2 per million input tokens and $10 per million output tokens. He suspects the figure is too high, since the job can wait and every request repeats the same long instructions.

The full Claude Platform price list is on the Pricing page, https://platform.claude.com/docs/en/about-claude/pricing, and it includes batch discounts and prompt caching rates. Batch API requests are 50% off input and output. Cache reads are priced per model: 5% of the base input price on Claude Sonnet 5.5 ($0.10 per million tokens), 2.5% on Claude Fable 5.2, and 10% on models without a special rate. Ibrahim should look up the rate for each model in his estimate.